The LawY MCP server, which connects Claude to a user's LawY legal matters, provides 11 tools. In alphabetical order they are `add_document`, `create_folder`, `list_granted_documents`, `list_granted_folders`, `list_granted_matters`, `move_document`, `read_document_text`, `read_original_document`, `request_document_upload`, `search_granted_documents` and `update_existing_document`. These names appear in the LawY plugin's listing in the Claude marketplace.